**Am I right that the Kajabi connector for Claude only creates things and can't look at my contacts or sales?**

No, that belief is mistaken. Many of the Kajabi connector's tool names do start with `create_` or `add_`, but it also has read tools, which retrieve existing information. Its Claude marketplace listing names three: `search_contacts`, `list_orders` and `get_site_summary`. The listing says these read tools help users analyze their audience and revenue without leaving Claude. Someone who wants to review orders or find contacts can therefore ask in the conversation with Claude.